A sales operations analyst built an internal page that drops reps into their demo calls. One rep reports that the page claims his call isn't there, although he believes the number is valid.

The page runs on the Zoom Meeting SDK for Web, which reports this as "Meeting does not exist" (Error 3001 or 3610). Three causes appear in the troubleshooting guide of the Zoom plugin for Claude, each with its own fix.

The meeting number may be wrong: check for typos, and use the 9-11 digit number, not the Meeting ID from the API. The meeting may have been deleted or may have expired, in which case a new meeting must be created. Or the meeting may not have started yet, so the participant waits for the host, or "join before host" gets enabled.

The analyst starts by checking which identifier her page passes along.